At a marketing agency, two administrators disagree about whether the efficiency option for unified Chat and Cowork is on for the copywriters, and about who last changed it. Office manager Farida has searched the activity records for the word "efficient" among the type names and found nothing for it.

The activity exists in the Claude Compliance API feed under a different-looking name: `org_model_low_agentic_mode_updated`. It records that an administrator turned efficient mode for unified Chat and Cowork on or off for an organization or a role.

```
GET /v1/compliance/activities?activity_types[]=org_model_low_agentic_mode_updated
```

The boolean `enabled` field says whether efficient mode is now turned on for that organization or role. To find the copywriters' setting, Farida looks for records where `principal_type` is `"rbac_role"` and `principal_id` matches their role, along with any `"org"` records. The `actor` field shows who made each change.